**Q: Is SEP-985 a breaking change for MCP authorization?**

No. SEP-985, titled "Align OAuth 2.0 Protected Resource Metadata with RFC 9728," describes itself as fully backward-compatible. It is a Standards Track proposal for the Model Context Protocol (MCP), created on 2025-07-16, and it reached Final status. The proposal kept the WWW-Authenticate header, which already pointed clients to a server's protected resource metadata (the document that names its authorization server), and added a fallback to a well-known path that MCP already defined.

Keep its status in mind before you build against it. A Final SEP is preserved as a historical record of the design as accepted, and protocol changes made after finalization are not reflected in it. The current MCP specification and its changelog hold the authoritative requirements.